**What follows a hook's approval of `ExitPlanMode`**

A `PermissionRequest` hook that approves `ExitPlanMode`, the tool Claude calls to proceed after presenting a plan, causes Claude Code to exit plan mode and restore whatever permission mode was active before plan mode was entered. The transcript displays "Allowed by PermissionRequest hook" where the dialog would have appeared. This path has one limit compared with the approval dialog: it always keeps the current conversation, and it can't clear context and start a fresh implementation session.